Domain for Anything by WeInc is a Claude plugin for pointing domains, and one of its uses is moving an old domain to a new site while keeping every path. Its settings are not fixed once made: at any time the user can change where a domain points, or disconnect the domain entirely.